**Q: I already use Bonsai for my consulting clients. What actually changes if I hook it up to Claude?**

You can run your client work by asking Claude in ordinary language. Bonsai's listing in the Claude marketplace says the connection covers that work "from first lead to final invoice." At the start of an engagement you might say "Add a $12,000 deal for Acme," and at the end, "Invoice Acme for 10 hours at $150." Both requests are examples that Bonsai suggests trying. The benefit, in Bonsai's own pitch, is "Less admin, more time for paid work."